**Worked example: a test-running tool served by the Managed Agents session tool runner**

A Claude Managed Agents code-review agent declares a custom tool called `run_tests` with one required string input, `test_path`. The goal is to have the Anthropic Python SDK execute that tool whenever a call is allowed. The session tool runner does this, returns each result to the session, and handles its own reconnection.

```python
import asyncio

from anthropic import AsyncAnthropic, beta_async_tool

@beta_async_tool
async def run_tests(test_path: str) -> str:
    return "All 42 tests passed."

async def main() -> None:
    client = AsyncAnthropic()
    runner = client.beta.sessions.events.tool_runner(session.id, tools=[run_tests], max_idle=None)
    async with asyncio.TaskGroup() as group:
        running = group.create_task(runner.until_done())
        await follow_session(client)
        running.cancel()

asyncio.run(main())
```

The tool comes first. It is an `async def` under the `@beta_async_tool` decorator, and its name matches the custom tool's name on the agent exactly.

In `main`, the runner is built from the ID of an existing session, the list of tools and `max_idle=None`. `runner.until_done()` starts as a task in an `asyncio.TaskGroup`, which requires Python 3.11 or later. The program then awaits `follow_session(client)`, and cancels the runner's task when it returns.

`follow_session` is a coroutine you write with the async client. It sends the `user.message`, reads the event stream, answers paused calls and reconnects until the turn ends.

The sample tool returns a fixed string. A real one might call a synchronous test harness, and an async tool must not block. Pass such work to `asyncio.to_thread`, and do the same for any blocking step in the function that decides approvals.